**Q: I was going to key my dashboard table on `connector_display_name`, since it looks like the one unique, friendly label per connector. Any problem with that?**

Yes, on two counts. In the Claude API's Get Connector Usage endpoint (`GET /v1/organizations/analytics/connectors`, Claude Enterprise plan, `read:analytics` scope), display names are not unique, and the field is null in three cases: when `connector_name` is already a readable name, when an opaque connector id cannot be resolved to one of the organization's connectors, or when display-name resolution is not enabled for the organization.

The same connector can also span rows: its claude.ai usage may appear in a separate row with a readable `connector_name`. The row's stable key is `connector_name`, so use that as the key and show `connector_display_name` as a label when it is present.